**When the last sign-in decides a Claude role**

A person's most recent sign-in can determine which group-to-role mappings apply to them. If they last came in through the parent organization's Okta application, that identity provider's mappings supply their role, and if it was Microsoft Entra, Entra's mappings do. This is the rule for just-in-time (JIT) provisioning under a Claude parent organization using the multiple identity providers beta, which requires centralized management and is offered on Enterprise plans and Claude Platform.